**Running many Claude Managed Agents sessions on your own Kubernetes cluster**

A team that wants to host the sandboxes for Claude Managed Agents itself, for many concurrent sessions and with no two sessions sharing a sandbox, can run one gVisor pod per session on Kubernetes. The kubernetes-sigs Agent Sandbox controller manages those pods. The setup takes a dispatcher, a sandbox image and a Helm chart that installs the two of them on the cluster. Anthropic keeps all three pieces together under `sandboxes/` in the anthropics/anthropic-cli repository.